A shell and a file editor, executed by the evaluation harness in a container belonging to each task, served as the agent's tools in one of Anthropic's cost studies. They were supplied to Claude Managed Agents as two custom tools standing in for the built-in ones. With effort at `high` and two runs for each model across 74 tasks, this setup produced Anthropic's Terminal-Bench 3 cost results.